Claude Haiku 4.5 is the only model whose extended thinking status is available on all listed platforms. Those are the Claude API, Amazon Bedrock, Amazon Bedrock (bedrock-runtime), Claude Platform on AWS, Claude Models on Google Cloud (Anthropic managed and Google managed), and Microsoft Foundry hosted on Azure or on Anthropic. Amazon Bedrock and Azure-hosted Foundry name no other model. Extended thinking, a legacy Messages API feature, sets a token budget for Claude's reasoning with `thinking.type: "enabled"` and `budget_tokens`.